**Comparison: two sample Claude Code prompts in Anthropic's agentic coding guide**

The appendix of Anthropic's guide "Scaling agentic coding across your organization" offers two long sample prompts, one for diagnosing a fault and one for building something new.

| | Content-rich prompt example | Well-structured prompt example |
|---|---|---|
| Job | Debug 500 errors on login attempts | Build a complete REST API for user management with authentication, validation and comprehensive testing |
| What follows the task line | Evidence about an existing app | Project requirements for a new one |
| Labeled parts | Environment information, full error information, browser console error, reproduction steps, expected vs. actual behavior, relevant code files, visual context, additional context, what was tried | Tech stack, functional requirements, expected API endpoints, data model requirements and more |

Both prompts name technologies, but for different purposes. The debugging prompt records what is installed. It gives the operating system (macOS Sonoma 14.2.1), the Node.js and npm versions (v18.17.1 and 9.8.1), the framework and database versions (Express.js v4.18.2 and PostgreSQL 15.3), and key dependencies with version ranges such as `pg: ^8.11.3`.

The build prompt instead prescribes what Claude Code should use. It calls for Node.js v18+ with Express.js, and for PostgreSQL accessed through raw SQL queries with no ORM. Authentication uses JWT tokens with refresh token support, inputs are validated and sanitized, and API testing is done in Jest with supertest. For security it lists rate limiting, password hashing with bcrypt, and CORS. Documentation takes the form of an OpenAPI/Swagger specification.